**Q: Which event name should I filter on to catch changes to the Claude Console option that lets API keys do sensitive Admin API actions?**

Look in the Activity Feed of the Compliance API. A change to **Allow API keys to perform sensitive actions** is recorded there in `claude_organization_settings_updated`, as an update named `api_key_sensitive_actions_enabled`. Filter on the first name, then check for the second.

The setting lives on the Claude Console's Security page and decides whether API keys may send sensitive actions, the Admin API requests that change access, weaken protections, or move data. It's worth watching because, while it's on, someone who finds a leaked key can perform those actions as well.